Why would the Claude Enterprise MCP tunnel proxy, `mcp-proxy`, stop connecting to a server in `10.0.0.0/8` right after someone allowed one new range? The three default ranges, `10.0.0.0/8`, `172.16.0.0/12` and `192.168.0.0/16`, apply only until a custom list exists. From then on, the custom list is the whole list, and any default range still in use has to be written into it. The field with this behavior is `upstream.allowed_ips`, which takes IPv4 addresses or ranges.